**Finance says my Claude Code spend dashboard is about 100x too high. I just summed the cost field from the Analytics API. What did I get wrong?**

The unit. `estimated_cost.amount` in the Claude Code Analytics API is expressed in US cents, so a value of 113 means $1.13 for that model, not $113. Seeing `"currency": "USD"` beside it is an easy way to be misled: that field gives the currency code, which is always `USD`, while the number still counts cents. Divide by 100, as in this Python example where `records` holds the `data` entries:

```python
cents = sum(
    m["estimated_cost"]["amount"]
    for r in records
    for m in r["model_breakdown"]
)
dollars = cents / 100
```

The figure is an estimate, so label it that way.